Viewing or replacing a tunnel token always leaves a record: each reveal and each rotation is written to the organization's Compliance API activity log. This holds for MCP tunnels on Claude Platform (research preview). A reveal happens through the eye icon, **Show token**, after which the copy icon gets the value for your tunnel stack's secret store. A rotation happens through **Rotate token**, which issues a new token and invalidates the old. All of these controls sit under **Connection** on the tunnel's detail page in the Claude Console.